**Worked example: a re-registered login in the plugin marketplace**

Suppose the plugin marketplace in anthropics/claude-plugins-community lists several external github.com entries under one owner login. The committed baseline used by the `owner-liveness-sweep` action records the GitHub account id that this login resolved to when first seen. None of these entries is currently being bumped to a new SHA.

On a later run, the sweep resolves the login and gets a different account id. Its README gives the reasoning for what that implies: account ids are stable for the life of an account, so a new id under the same login means the login was released and then re-registered. The sweep classes this as `identity_changed`, the only finding class that fails the run. Every entry under that owner now needs review before any further bumps.

The per-bump companion check would not have looked at these entries. It lives in the `bump-plugin-shas` action and verifies only the entries that action is about to bump. The sweep runs over the whole corpus, entries not being bumped included, which is how it sees drift that a per-bump gate never does.

Even with a failed run, the listings stay as they were. The sweep is report-only: it writes the finding to the step summary and to a findings JSON, and it neither edits the marketplace nor removes any entry.